Priya runs IT for a logistics firm and has just connected Claude to the company's issue tracker. Claude uses it in some Slack channels, yet in #warehouse-ops it behaves as though the tracker was never connected.

The cause is where the access was applied. In Claude Tag, which puts Claude in Slack, a channel session can use only access that an admin applied in one of four places: the channel itself, the channel's workspace, all of Slack (the **Slack** page), or a channel rule, meaning a bundle an Owner applies to a channel name pattern. Access applied anywhere else in the organization is invisible to the session, and no request from the session's sandbox can carry a credential that doesn't apply to its channel.

Priya needs to apply the tracker access in one of those four places so that it covers #warehouse-ops.